**How Wondr Health Prepared for an AI Coach Build: Three Practices**

Wondr Health, a digital health company with a weight management program, worked with the engineering firm Blank Metal to build Wonda, an AI coach powered by Claude through Amazon Bedrock. Three practices from Anthropic's case study of that project are set out here as steps for a team planning similar work.

**1. Bring the material before the build starts.** Wondr came to the engagement with user personas, program content, escalation guidelines, and a personality document. Escalation here means passing a conversation from the AI coach to a human coach. With these materials ready, weeks of discovery were compressed into days, which accelerated the build.

**2. Identify who has to trust the system, and answer each group separately.** Trust was the engagement's hardest problem, and two groups were involved at the same time. End users would need to trust Wonda in sensitive conversations, and the persona and safety design addressed that need. Wondr's clinical team needed enough confidence to put Wonda in front of those users, and evaluation earned it.

**3. Give the clinical team the tool early.** The project included a Next.js testing console on Vercel, where Wondr's clinical and coaching teams could test Wonda's responses across six user personas without engineering support. This console is what earned the clinical team's trust. The project team attributed the result to the clinicians' timing and role: "Getting them into the tool early, as a partner in evaluation, not a gate at the end, was what built that confidence."